# Reading the `__main__` block of the orchestration mode script, line by line

In Anthropic's Python example for the Claude API, orchestration mode is a session-level switch. While it is on, the model farms substantive work out to parallel subagents through a tool named Workflow. System messages placed mid-conversation announce the switch, so the model and platform must support them. The example uses `claude-opus-5-6` at `xhigh` effort and ends with this block:

```python
if __name__ == "__main__":
    task = (
        sys.argv[1]
        if len(sys.argv) > 1
        else "Explore the current directory, then give a thorough review: what it does, "
        "code-quality issues, and concrete improvements."
    )
    agent = ModeAgent(MODEL)
    print(agent.turn(task))
    agent.set_mode(False)
    print(agent.turn("Briefly summarize what you found above, no fan-out needed."))
```

**`task = ...`** Only the first command-line argument is read. Without one, the script falls back to a full review of the current directory: its purpose, its quality problems and specific ways to improve it.

**`ModeAgent(MODEL)`** `ModeAgent` is the example's agent loop class. Its `mode_on` argument defaults to `True`, so the session begins orchestrating.

**First `turn`** Here `claude-opus-5-6` should look around with a handful of bash commands, call Workflow without being asked, and merge the subagent reports into one answer. A trivial or conversational task is handled solo, because the mode reminder says so.

**`set_mode(False)`** This call sends nothing. It queues an exit notice, which is appended as a system message right after the next user message.

**Second `turn`** The summary request runs in the same conversation with the mode off, where Workflow is opt-in per request again.

Before executing this block, note that its bash tool has no sandbox. Commands written by the model run directly on your machine, from several agents in parallel.